**A result that the server ignores**

A client finishes a tool, sends the output, and it counts for nothing. In a Claude Managed Agents (beta) session with async tools, this happens when the server closed the call mid-execution, as it can at an interrupt. Closing doesn't halt the client's code, and a self-hosted worker may still go ahead with the call as well. To notice a closed call, the client watches for the error result from the server.